**Top-level `cache_control` on some turns but not others**

A client that wants each turn cached sends a top-level `cache_control` on every request of a server-held conversation, because the Claude Messages API treats it as a fixed field. Fixed fields are the ones that a message thread (beta, header `message-threads-2026-08-12`) expects to stay constant across its requests. If the client needs different values, it opens a new thread for them; otherwise it restores the originals and carries on. The 400 that signals such a difference has the `error_code` `thread_fingerprint_mismatch`.